Surprise requests for access ruined the last setup attempt at a board-game publisher. The developer of a playtest-feedback agent was interrupted for one key, then another, and learned only days later that one of them didn't work.

The Claude Managed Agents onboarding flow, run with `/claude-api managed-agents-onboard`, handles each credential in two stages. First it is flagged, at the moment the agent's design makes it relevant. If the job names Linear, for instance, the flow suggests the Linear MCP server as the connection to that service and adds a notice such as "Linear MCP -> you'll need a Linear API token at kickoff". Nothing is collected at that point.

Collection happens once, at session setup, a session being one run of the hosted agent. There the credential binds through `sessions.create()` and is exercised by a smoke test.